Reporting without blocking is how an endpoint detection and response (EDR) sensor works when it runs inside the virtual machine where Claude Cowork executes code. Activity that the sensor detects goes to the security team's existing tools, and the sensor does not stop it. Anthropic described this behavior on November 2, 2026, for the Claude Cowork EDR sensor beta.